**Incident review: an overnight Managed Agents job that never finished**

This hypothetical review concerns a scheduled TypeScript job that uses `client.beta.sessions` from `@anthropic-ai/sdk` to run a Claude Managed Agents session while nobody is watching. Its agent uses the `auto` permission policy.

**Finding 1: a paused call went unanswered.** The authors assumed that only `always_ask` pauses tools. Under `auto`, a call for which no determination was made also arrives with `evaluated_permission === "ask"`, on either an `agent.tool_use` or an `agent.mcp_tool_use` event, and it waits for the client. The job had no branch for this case.

One engineer proposed approving everything, and the team rejected that: a client must never answer `allow` to every paused call. The decision should come from a person or from a rule in the team's own code, and an unattended run answers `deny`.

```typescript
case "agent.tool_use":
case "agent.mcp_tool_use":
  if (event.evaluated_permission === "ask") {
    await client.beta.sessions.events.send(session.id, {
      events: [{ type: "user.tool_confirmation", tool_use_id: event.id, result: "deny" }],
    });
  }
  break;
```

**Finding 2: the logs lacked the opening events.** The job sent its `user.message` through `client.beta.sessions.events.send` and only afterwards called `client.beta.sessions.events.stream(session.id)`. Events that occurred before the stream opened were never delivered on it. The two calls were swapped.

**Finding 3: one run was wrongly marked successful.** Its stream closed without an error in the middle of the turn, and the job read the quiet exit as completion. A stream can fail, and it can also simply end early. The job now reconnects until it has read the status event that ends the turn.